**Q: Unknown `type` or `status` shows up while ingesting the whole Compliance API Activity Feed. Throw, drop, or keep?**

Keep it. A handler for the full Activity Feed (`GET /v1/compliance/activities`) should pass through any activity `type` it does not recognize, and the same rule covers field values.

Security posture activities are a good test. A handler written without them in mind will meet the type `org_security_control_attestation_updated` and fields like these:

```json
{
  "type": "org_security_control_attestation_updated",
  "control": "directory_sync_enabled",
  "action": "attested",
  "status": "accepted_risk"
}
```

Here `control` names a recommended setting or practice, `action` says what happened to a person's recorded statement about it, and `status` is that statement's value. If your code has no case for one of these strings, forward the activity anyway. Review the default branch for `type` and for each field you match on.